Five stored Slack workspace settings can be lost for good without appearing in a Terraform plan: `enabled`, `instructions`, `model`, `environment_id` and `guest_policy`. This happens when a workspace already holds Claude Tag values, such as those saved from claude.ai, and the configuration's `settings` omits them. Each omitted value is cleared the first time the configuration is applied, the setting becomes inherited, and there is no way to bring the old value back. The Anthropic Terraform provider documents this behavior for its `anthropic_beta_claude_tag_slack_workspace` resource.